Setting `budget_tokens` in a Claude API request means using extended thinking, a deprecated setting for earlier Claude models. The number gives Claude a fixed thinking budget, and it sits beside `"type": "enabled"` in the `thinking` parameter, as in this argument from the Python SDK:

```python
thinking={"type": "enabled", "budget_tokens": 10000}
```

Its intended place is wherever adaptive thinking isn't available, as on Claude Haiku 4.5 and Claude Opus 4.5. Adaptive thinking replaces the fixed number with `output_config.effort`. Claude Opus 4.6 and Claude Sonnet 4.6 still accept a budget but deprecate it, and Claude 4.7 and later models answer `"enabled"` with a 400 error.